`max_items` is one of two optional arguments on the `anthropic_telemetry_destinations` data source in the Anthropic Terraform provider. It is a Number that sets the maximum number of items to fetch. When `max_items` is unset or 0, every item is fetched. The other optional argument is `workspace_ids`, a List of String.

```hcl
data "anthropic_telemetry_destinations" "some" {
  max_items = 10
}
```